Beyond the accounting ledger, the report-builder skill in Anthropic's Small Business plugin draws on several other tools. HubSpot supplies deals, stages, owners, close dates and pipeline value. PayPal, Square and Stripe supply settlements, fees, refunds and transaction detail. Shopify supplies orders, SKU-level revenue and fulfillment status. Ramp and Expensify supply card spend and expense detail. Within this skill both Ramp and Expensify are read sources, and Expensify is read-only search.